**Dynamic workflows: a plan enforced by code**

A Claude Code dynamic workflow is a JavaScript orchestration script that Claude writes and the `Workflow` tool's runtime executes. Its plan is enforced by code. In a fact-check, the skeptic pass, where agents try to refute confirmed verdicts, runs after the verifiers because the script's control flow puts it there. No step depends on Claude remembering an instruction.